**When a Claude subscription cancellation takes effect**

Cancelling a Claude Pro, Max, or Ultra subscription does not end the plan on the spot. The cancellation takes effect at the end of the current billing period, and the subscriber can continue using the paid plan until that point. A gifted plan follows its own date instead: it lasts until the gift's end date, and then the account moves to the Free plan.